Luis is a backend developer about to give an agent access to his repository and his error tracker. His question is simple: if hostile text in a stack trace tells the agent to print its secrets, what would come out?

In the Sentry autofix quickstart from the anthropics/claude-quickstarts repository, the credentials stay outside the Claude Managed Agents sandbox, which is where the agent's shell and code run. A git proxy injects the GitHub token. The MCP proxy injects the Sentry tokens used with the Sentry MCP server. Code in the session can use both and read neither.

This matters because the shell runs without per-command approval and the sandbox reads error text that anyone who can send the service a request can write. Keeping credentials outside is one of four bounds the quickstart places on an injected instruction.